In a long conversation, finding the one spot where effort was altered could take some searching, but the Claude API names it. When thinking is off and a per-message effort change picks a new level, the 400 `invalid_request_error` gives the offending message, the level it set, and the level that was active earlier. A developer goes to that message and removes the change, or turns to adaptive thinking by omitting `thinking` or sending `{"type": "adaptive"}`. The message template is `messages.{i}: output_config.effort '{level}' differs from the '{current}' in effect before it; effort cannot change when thinking is disabled on this model. Use effort '{current}', or enable thinking.`